**Porting notes: carrying refusal fallbacks to another provider in PHP**

A refusal fallback retries a refused Claude request on a second model. When a PHP application moves between providers, the fallback wiring may need to change, and the Anthropic PHP SDK presents three cases.

*Starting point: server-side support.* The application adds two arguments to the beta call `$client->beta->messages->create()`:

```php
fallbacks: [['model' => 'claude-opus-4-8']],
betas: ['server-side-fallback-2026-07-01'],
```

*Destination without server-side support.* The SDK can perform the retry itself for `->beta->messages` calls. Two classes from `Anthropic\Lib\Middleware` are involved, and they go in different places. The middleware is given to the client:

```php
requestOptions: ['middleware' => [new RefusalFallbackMiddleware([['model' => 'claude-opus-4-8']])]]
```

The model string must be rewritten as the ID that the destination provider uses for that model. The state object is given to requests. Create it with `$state = new BetaFallbackState();` once for each conversation, and pass it like this:

```php
requestOptions: ['fallbackState' => $state]
```

*Destination is Amazon Bedrock or Microsoft Foundry.* `MantleClient` (Bedrock) and `Foundry\Client` (Foundry) have no `->beta` through at least SDK 1.22.0. Since `RefusalFallbackMiddleware` retries `->beta->messages` calls, these clients give it nothing to act on, and the application writes the retry itself. A Bedrock port has two further consequences: model IDs take an `anthropic.` prefix, as in `anthropic.claude-opus-5-5`, and Claude Fable 5.2 is not on `MantleClient`, so an application built on that model must pick another one there.